A developer running a recipe-suggestion app sees that some requests feel slow. The rest of her backend already sends traces to a monitoring tool, but the calls to Claude are a blank spot that she fills with hand-written log lines.

Claude Platform supports OpenTelemetry, the tracing standard, so her Claude calls can be traced instead of logged by hand. The support comes in two forms: SDK tracing and API tracing. They differ in what they cover, so her first step is to compare their coverage against what she needs to see.

The setup differs as well. SDK tracing uses an install command for her language and a tracer provider. API tracing uses a destination added through the Admin API or the Console. The coverage comparison is in the OpenTelemetry overview at `https://platform.claude.com/docs/en/manage-claude/opentelemetry.md`.